The Wix plugin for Claude has a developer side in addition to its website-building side. For developers, its stated purpose is to "build, manage, and deploy Wix sites and apps with AI-assisted development." Both sites and apps fall within its scope, and the work it supports spans three activities: building them, managing them and deploying them. It appears in the Claude marketplace as "Wix: AI website builder & custom domains".